A team that wants Claude Code to plan before touching certain parts of a codebase can name those parts and list the steps Claude must take first: weigh the impact on other named components, build an implementation plan, and prepare a test plan covering specified functions. The placeholders X, Y, Z and A, B, C are filled in with the project's own names:

```
1) Before modifying code in the following locations: X, Y, Z
	- Consider how it might affect A, B, C
	- Construct an implementation plan
	- Develop a test plan that will validate the following functions...
```

Anthropic gives this as a sample CLAUDE.md workflow instruction in "Using CLAUDE.md files: Customizing Claude Code for your codebase," dated November 25, 2025.